Claude for Teachers for schools and districts places the terms and privacy agreement with the organization: the school or district holds them. Anthropic provides K-12 Terms and a Data Processing Agreement at the school and district level. As a result, one set of FERPA-aligned commitments applies across the entire organization.